**I set up GitHub for Claude Tag already. Is GitLab the same process?**

*I expected to install an app again, but I can't find one for GitLab.*

The two authenticate differently in Claude Tag. GitHub uses the Claude GitHub App, which is installed separately. GitLab uses an access token pasted into the GitLab connector, with a service account's personal access token as the recommended kind.

Self-managed setups also diverge:

| | GitLab | GitHub |
| :- | :- | :- |
| Authentication | Service account's personal access token | Claude GitHub App |
| Self-managed | Hostname under **Advanced > Allowed websites** | GitHub Enterprise setup |

So for GitLab, create a token there and add it under **Organization settings > Claude Tag > Claude's connectors**.